Swapping forty old chat turns for a short recap cannot be done inside the conversation that the Claude Messages API is already holding, since nothing stored there can be replaced. The recap has to become the opening of a second conversation. Produce the text in your application, place it in `messages` as a normal message, include `system` and `tools` again, and mark the request with `"thread": {"type": "create"}`. This is how compacting works with message threads, the beta feature enabled by the `message-threads-2026-08-12` header. Setting the on-demand `compaction` parameter on a request with `thread` returns a 400.